A gym chain freezes changes to its workout-plan app through every holiday season, and the developer wants to know whether a model could be retired during the freeze planned for October to December 2027.

Each of the latest Claude models has a "not sooner than" retirement date:

* Claude Haiku 5.5: October 7, 2027
* Claude Fable 5.2: November 9, 2027
* Claude Opus 5.6: December 21, 2027
* Claude Sonnet 5.6: December 21, 2027

All four dates land inside the freeze. They mark the earliest possible retirement, so none of them is a scheduled shutdown, but the commitment does not extend past them. Opus 5.6 and Sonnet 5.6 cover the most of the period.

The dates are Anthropic's commitment for the platforms that Anthropic operates. Partner-operated platforms set their own dates, so an app hosted on one of those must use that partner's schedule.